Calls that a hook did not stop in earlier versions of Claude Code may be blocked after updating to 2.1.326. The hooks at risk are those that always print a block decision, because that decision is now honored in more cases. The field and value involved are `"decision": "block"`.